A user profile ID on the Claude API is the identifier that Anthropic assigns when an organization creates a user profile for an end customer, meaning a customer who uses Claude through the organization's product or platform. The ID is opaque. None of the details that the organization provided are held in it. The organization sends this ID with every request it makes for that end customer.